**Q: I'm about to delete my Claude account. I ran a data export yesterday, so my artifacts are safe, aren't they?**

They aren't. A Claude data export holds links to your artifacts, not their text or files, and you can't open those links after your account is deleted or closed.

Before you go ahead, save each artifact you want to keep. Open it while your account is still active, then export or download it if that option is available.

Don't count on a final email to rescue them, either. The export that's emailed to you when a personal account closes contains no artifacts, so the saving has to happen before the account is deleted or closed.